**Q: Install steps for the Claude Code config in anthropics/cwc-long-running-agents?**

Three commands install it:

```bash
cp -r .claude/ /path/to/your/project/
chmod +x /path/to/your/project/.claude/hooks/*.sh
cd /path/to/your/project && claude
```

The first command copies the `.claude/` folder from the repository's `claude-code-config` directory into your project. The second makes the hook scripts in `.claude/hooks/` executable. The third moves into the project and starts Claude Code. Replace `/path/to/your/project` with your project's actual location. The hooks require `bash`, `git` and `python3`, and they silently do nothing if python3 is missing. The copied folder is a starting point, so adapt its file paths and matching rules to your project.